Some Messages API code built for Claude Opus 4.1 or Claude Opus 4.5 ends its message list with assistant text that the application wrote itself. Sent to Claude Opus 5.6, a request shaped that way fails with status 400. The developer should remove that closing assistant turn and state the requirement through system prompt instructions or structured outputs. The technique that Claude Opus 5.6 refuses here is known as prefill.